`--fasta`, `--gtf` and `--star_index` are the nf-core/rnaseq parameters for a custom reference, according to the version 3.22.2 reference in the nextflow-development skill of Anthropic's Bio-Research plugin. `--fasta` takes the genome FASTA file and `--gtf` takes the annotation file. `--star_index` points to a pre-built STAR index and is optional, since the pipeline builds the index if it is absent.

```bash
--fasta /path/to/genome.fa \
--gtf /path/to/annotation.gtf \
--star_index /path/to/star/  # Optional, builds if absent
```